**Q: I've heard a flat "no" on zero data retention for Managed Agents outcomes. Is that the whole story, or are there exceptions?**

There is one exception. Outcomes in Claude Managed Agents, the beta feature in which an agent iterates toward a result that a grader checks against a rubric, are not eligible for zero data retention (ZDR), except for self-hosted Managed Agents under Legacy ZDR.

Both parts of that exception matter: it covers Managed Agents that are self-hosted and that fall under Legacy ZDR. Outside that case, treat outcomes as ineligible. An outcome runs within a session, and Managed Agents sessions are stateful resources whose transcripts persist until you delete them.